A developer building a ski-resort chat assistant has been typing out a JSON schema by hand for a weather lookup, and it keeps drifting away from the Java code that performs the lookup. The Anthropic Java SDK removes the duplicate: for tool use, where Claude asks your code to run a function, the SDK can derive the tool and its parameters from a plain Java class. Two Jackson annotations from `com.fasterxml.jackson.annotation` supply the wording. `@JsonClassDescription` goes on the class and describes the tool. `@JsonPropertyDescription` goes on each public field and describes that parameter.

```java
import com.fasterxml.jackson.annotation.JsonClassDescription;
import com.fasterxml.jackson.annotation.JsonPropertyDescription;

@JsonClassDescription("Get the weather in a given location")
static class GetWeather {

    @JsonPropertyDescription("The city and state, e.g. San Francisco, CA")
    public String location;
}
```

The class must be top-level or a `static` nested class. It is registered through `addTool()` on the beta `MessageCreateParams` builder.